When a Claude Code subagent's responses don't match the way your main conversation answers, its separate system prompt can be the reason. Each subagent works under a prompt of its own, built for a custom subagent from its markdown body or `prompt` field plus environment details. Apart from forks, subagents are therefore unaffected by your output style.